**Ending retries when a user walks away from a request**

Say a user closes a chat window while an async Claude API call from your Java application is still pending or retrying. You want the network request dropped and no further attempts made. With the Anthropic Java SDK on Java 9 or later, both happen when you cancel the `CompletableFuture` that the call returned, such as the `CompletableFuture<Message>` from `client.async().messages().create(params)`. Keep a reference to that future so it can be canceled, and note that the behavior depends on running Java 9 or newer.